A page of model reasoning can become one line stating its conclusion, while a user's request should reach the summary in nearly its original words. That asymmetry is deliberate in the prompt recommended for compacting Claude Fable 5.1 conversations on the client. Shortening the assistant's side is allowed only while six required categories remain intact: difficulties and their handling, approaches considered, requests and decisions, current status, open items, and hard-to-reconstruct details. For those, the prompt says "Be complete on these even at the cost of length".